Confirm who you are talking to before you take an identity URL from an organization that runs agents in Claude Managed Agents. The channel must let you verify that the sender really is that customer. Then look at the start of the URL, which has to be `https://identity.anthropic.com/issuers/`. A URL that clears both steps can be stored as the customer issuer that your authorization server trusts for workload authorization grants, the beta agent JWTs available by request.